**Q: Closed the dialog before copying the GitLab webhook token Claude gave me. Where can I view it again?**

You can't view it again, since Claude shows that token once, but you can generate a replacement. For a GitLab-synced organization plugin marketplace (beta, Claude Team and Enterprise plans), this token belongs to the webhook that triggers automatic sync when you push to the default branch. Open the marketplace's menu and choose "Configure webhook," click "Remove webhook," and then click "Enable webhook." Claude issues a new token, and the old one stops working. Enter the new value on the webhook under Settings > Webhooks in your GitLab project, with Push events enabled.